**I'm porting a Claude tool-use service from Python to Go. In Python I never wrote a schema. What replaces that?**

Struct tags. The Tool Runner in the Claude SDKs, currently in beta, generates each tool's input schema for you, but it reads a different construct in each language:

- **Python:** function signatures
- **TypeScript:** Zod schemas
- **Java:** annotated classes
- **Go:** `jsonschema` struct tags
- **Ruby:** `BaseTool` subclasses

Your Python version got its schemas from function signatures. In Go, you put `jsonschema` tags on a struct and the Tool Runner builds the schema from them. If you skip the Tool Runner and take the manual approach, you write the raw JSON Schema yourself.